# Walking Through a Multi-Slide Strip Profile, Page by Page

A strip profile is a company profile prepared for pitch books and deal materials. The fsi-strip-profile skill, found in the investment-banking plugin of Anthropic's anthropics/financial-services repository, suggests an order for the pages that follow the four-quadrant opening slide. The walkthrough below pairs that order with the skill's chart choices.

**Before the first slide.** The skill names `examples/Nike_Strip_Profile_Example.pptx` as a file to consult for layout inspiration, and it says to adapt the colors to each company's own brand.

**After the first slide.** Layouts become free-form. A page can be split into two columns at 40/60 or 50/50, given over to a full-slide chart, or arranged with a sidebar. Every such page expands on first-page content and keeps the typography and color scheme consistent.

**First topic: Products/Market.** If this page shows product mix, the skill's chart type is a pie with percentages. If it shows a geographic breakdown, the chart is a horizontal bar.

**Second topic: Financial Analysis.** Revenue trends across multiple years can be drawn as either a line chart or a column chart. A financial comparison uses columns. One more mapping applies wherever share performance appears: a year of daily stock prices is plotted as a line.

**Third topic: Leadership.** This subject closes the suggested flow, which the skill writes as Products/Market → Financial Analysis → Leadership. The sequence is offered as a suggestion, while consistent type and color are expected across all of the later pages.